**New to this. What's the least error-handling code I can write for thinking blocks that stop matching the conversation?**

On Claude models with preserved thinking, such as Claude Sonnet 5.5, two approaches give a single result on every request.

The first is an append-only integration: return assistant turns exactly as received, reuse one copy of `system` and `tools` per conversation, and add updates as new messages at the end. Your code then causes no prefix check failures.

The second is setting `thinking.block_binding.prefix_mismatch_behavior` (beta header `thinking-binding-controls-2026-08-01`). Send `"error"` every time, and each failure becomes a 400 error to catch. Sending the setting with thinking off is itself a 400 error.

If you do neither, you need two paths: catch the 400, and also watch for failing thinking that reached Claude without an error.